Diego's agronomy startup has a Model Context Protocol (MCP) server whose tool returns photos from field cameras. He wants his Python client to hand those pictures to Claude along with the tool's text, though some cameras produce unusual file formats.

In the MCP Python SDK (2.4.0 or higher), a picture arrives as an `ImageContent` block. The Python "Build an MCP client" tutorial rewrites it as a Messages API image block with a base64 source, but only when its MIME type is one the Messages API accepts: `image/jpeg`, `image/png`, `image/gif` or `image/webp`. Any other image type gets a placeholder text block instead.

```python
SUPPORTED_IMAGE_TYPES = {"image/jpeg", "image/png", "image/gif", "image/webp"}

if isinstance(block, ImageContent) and block.mime_type in SUPPORTED_IMAGE_TYPES:
    content.append(
        {
            "type": "image",
            "source": {"type": "base64", "media_type": block.mime_type, "data": block.data},
        }
    )
```